Which thinking mode suits a Go application that calls Sonnet 4.6+, Opus 4.6+, or Fable / Mythos 5/5.1/5.2 through the Claude API? Thinking means Claude's internal reasoning, and the recommendation for these Claude 4.6+ models is to let Claude work out dynamically whether a request calls for it and how much to do. The developer still has a lever over cost and quality, because the `effort` parameter works alongside this mode. Its name is adaptive thinking, and the Anthropic Go SDK represents it with the type `anthropic.ThinkingConfigAdaptiveParam`.